Getting a typed object out of a streamed Claude API response in PHP takes one manual step. Suppose `Person` is a `StructuredOutputModel` and `$block` is the text block of the message that `MessageAccumulator` assembled from the stream's events. The object is created from the decoded text, because on an accumulated message the Claude PHP SDK gives `null` for `parsedOutput()`.

```php
$message = $accumulator->message();
// $block is the text block of $message
$person = Person::fromArray(json_decode($block->text, true));
```